**Is there an example of the Claude Agent SDK combining web search with making a real document?**

*I learn best from working projects. Has Anthropic published anything where an agent looks things up online and then hands back a finished file?*

Yes. Look at the Resume Generator demo, which lives in the `resume-generator` directory of the anthropics/claude-agent-sdk-demos repository. It is built on the Claude Agent SDK and generates professional resumes, using web search to find the material. You give it a person's name, it researches that person's professional background with `WebSearch`, and it ends by producing a one-page Word document in `.docx` format. The project is installed and started with npm, so you run `npm install` first and then `npm start` followed by the name.